The on-call tooling developer at a food delivery company wants some Anthropic events to page an engineer and others to pass quietly. Her first draft is a lookup table inside the converter that stamps a higher severity on the events she considers worrying.

The mapping of Compliance API Security posture activities to Open Cybersecurity Schema Framework (OCSF) 1.6.0 handles this differently. Every mapped event gets the same severity, `1`, which OCSF labels Informational:

```json
{ "severity_id": 1 }
```

No activity field feeds `severity_id`, and the value stays at `1` whatever the activity reports. Urgency is expressed one step later: an alert's priority is set in the detection rule that raises the alert. She can delete the lookup table, hard-code `severity_id` to `1` in the converter, and decide what pages the on-call engineer when she writes each detection rule.